**Q: I attached a CSV to my Claude Science chat, but the code running on my laptop can't read it. My employer's account is a HIPAA organization. How do I get my data in?**

That's expected. In HIPAA organizations, code in the virtual machine on your Mac or Windows PC can't read files attached to the chat. To use your own data there, select **+** in the message box, then **Add folder**, and add the folder that holds the file.

The other direction is restricted too: Claude can't add files from your computer or from SSH machines to the chat. Make sure the data has no protected health information (PHI), because Claude Science is not HIPAA eligible and isn't covered under the Business Associate Agreement.